**Q: Computer use or browser use for an agent that copies details from one tab into a form on another tab?**

Browser use. When the whole task happens inside webpages, the browser use tool on the Claude API is a closer fit than computer use, which operates a full desktop. Filling forms, reading page content, and working across tabs all fall within its scope. Declare it as a toolset:

```json
{
  "tools": [{ "type": "browser_toolset_20260801" }]
}
```

Leave out `name`, because the entry takes none, just like the computer use toolset. The toolset consists of member tools, and you switch individual ones off through the entry's `configs` field. The recommendation depends on the entire task staying in webpages; workflows spanning multiple desktop apps are computer use territory.